**Q: Why does Claude Code open and read files before it edits anything? I asked for a change, not a tour of my repo.**

That reading is part of a pattern called "observe first, then act." The agent uses its tools to gather information about its environment before it changes anything. For Claude Code, that means understanding the existing codebase before updating a file. Claude has no inherent knowledge of your specific project, so tool calls are how it learns the current state.

Computer Use, where Claude works with an interface through tool calls such as clicking and typing, follows the same pattern. When it tests a web application, each tool call returns a screenshot that shows the state of the interface before the next action.